Seeing a `code_execution_tool_result` block in a response to a web search request is expected behavior on the Claude API. The block carries code execution output, and it can appear when another tool in the request has code execution among its `allowed_callers`. No explicit configuration is needed for that to be true of web search: it is the default for `web_search_20260209` and later versions, `web_search_20260318` included.